Claude Enterprise gained a set of analytics and cost controls, announced by Anthropic in a Claude changelog entry titled "More visibility and control over Claude spend for admins." The release has four parts: usage and cost broken down by group and user, new value and usage tabs for Claude Code, the ability to ask analytics questions in plain language, and spend alerts. The changelog lists the account type for these features as Enterprise.